The operations director of a furniture maker is weighing a question before a rollout. If his staff adopt one of Anthropic's ready-made packages for a job role, will it be useful on day one, or does it need tailoring first?

Anthropic's answer is both. Each plugin in the anthropics/knowledge-work-plugins repository bundles the skills, connectors, slash commands and sub-agents for a specific job function. Out of the box, Anthropic says, they give Claude a strong starting point for helping anyone in that role. It also says the real power comes when a company customizes them with its own tools, terminology and processes, "so Claude works like it was built for your team."

For the director, that means installing a plugin and then adapting it: editing `.mcp.json` to point at the company's tool stack, and adding the company's terminology, org structure and processes to the skill files.